# Claude Tag Bundle Targets: an overview

The beta organization API on the Claude platform includes a group of endpoints for Claude Tag Bundle Targets. A Bundle Target represents one attachment of a Claude Tag Bundle to a Slack channel or a Slack workspace. All of these endpoints sit under the path `/v1/organizations/claude_tag/bundles/{bundle_id}/targets`, where `bundle_id` names the Bundle. There are four operations: List Bundle Targets, Attach Bundle, Get Bundle Target and Detach Bundle.

Two kinds of place can hold a Bundle, and the type `BetaClaudeTagBundleTargetCreate` reflects this. It is a union with one member for each kind:

```
BetaClaudeTagBundleTargetCreate = BetaClaudeTagSlackChannelBundleTargetCreate or BetaClaudeTagSlackWorkspaceBundleTargetCreate
```

A workspace attachment reaches beyond a single channel. Once a Bundle is attached to a Slack workspace, it can be used in the workspace itself and in every channel that the workspace contains.

Two of the four operations read data. List Bundle Targets, called as `GET /v1/organizations/claude_tag/bundles/{bundle_id}/targets`, reports the Slack channels and workspaces that a Bundle is attached to, ordered by `created_at` with the newest first. Ownership limits the list. It shows only channels and workspaces that the organization owns, and an attachment to anything else has no Bundle Target.

Get Bundle Target, called as `GET /v1/organizations/claude_tag/bundles/{bundle_id}/targets/{target_id}`, fetches a single Bundle Target. The `target_id` has to belong to the Bundle named in the path. If it identifies the Bundle Target of a different Bundle, the response is 404. A Bundle Target that was detached also produces 404.